Kenji maintains a Model Context Protocol (MCP) client for a warehouse team. A server author asks him for a standard switch that makes the model request one action at a time.

The exchange runs over MCP sampling, the feature that lets servers request model generations through a client. Sampling allows a model to issue multiple tool use requests in parallel, and turning that off is not part of the core MCP specification. An implementation that wraps a provider able to disable it MAY expose the option as an extension. OpenAI is one such provider, through `parallel_tool_calls: false`. Kenji can offer that for his OpenAI wrapper, while telling the server author that it is an optional extension and not a protocol feature.

Both should note that sampling is deprecated as of protocol version 2026-07-28: new implementations SHOULD NOT adopt it, and existing ones SHOULD migrate to direct LLM provider API integration.